**We're new to Claude in Microsoft Foundry and see "hosted on Azure" and "hosted on Anthropic." How do we decide between them?**

Anthropic's advice turns on what you need most. Choose "hosted on Azure" when running in your own Azure environment matters; this option comes with Azure authentication, billing, governance and a US data zone. Choose "hosted on Anthropic," previously called the Foundry Preview, when you need the full set of API features or a model that is not yet available on Azure. For example, a team whose application depends on a Claude model that Azure hosting doesn't yet offer would take the Anthropic-hosted option. Anthropic said it aims for feature and model parity between the two over time.